Some MCP servers work out their public URL by reading `Host` or forwarding headers on each request. Behind a Claude Enterprise MCP tunnel, such a server should have the tunnel hostname set in its own configuration. The reason is how the proxy treats requests: it supplies no forwarding headers, and it strips several that arrive. The removed request headers include `Cookie`, `Forwarded`, `X-Real-IP`, the `X-Forwarded-*` family, and others like them.